A customized `/write-query` skill in Claude Cowork carries three things specific to a team: its warehouse model, its certified metrics and its answer format. The skill originally comes from the Data plugin and takes on these details once it has been edited with the team's practices. Sharing it with teammates means every analyst writes SQL against the same definitions, and the business gets the same number whoever they ask.